**Questions and answers on placing concerns in an iOS Meeting SDK app**

These answers follow the iOS architecture guide in the Meeting SDK skill of the Zoom plugin, a partner-built Claude plugin in Anthropic's knowledge-work-plugins repository. The guide describes a layer model for an app that uses the Zoom Meeting SDK, and a reference flow of four stages that each carry one concern.

*Where does role/token policy belong?*
The reference flow pairs it with the Backend Sign Service. One of the guide's three reasons for splitting an app into app, orchestration, SDK adapter and backend layers is that the split keeps security-critical logic server-side.

*Which stage is tied to local state?*
The Meeting Coordinator is, since the flow pairs it with a local state store.

*What is the iOS UI associated with?*
Its concern in the flow is user intents.

*Where do SDK delegates and events appear?*
They are paired with the Meeting SDK stage. A delegate is an object that receives callbacks. According to the guide, the layered split stabilizes delegate/event ordering, which is the second of its reasons.

*Which layer holds the code that wraps MobileRTC services?*
That code is the SDK adapter layer. The guide defines this layer as MobileRTC service wrappers and lists it separately from the meeting orchestration layer.

*Does the guide say anything about upgrades?*
Its third and last reason addresses them: the split makes upgrade drift easier to isolate.